An on-call engineer at a publishing company finds that a script drafting book blurbs has started failing, though nobody changed its code. The script sends its requests to Claude Opus 4.7 and asks for fast mode rather than standard speed. That combination is the cause. When Anthropic brought fast mode to Claude Opus 5, fast mode requests to Opus 4.7 began returning an error. The model itself was not removed: Opus 4.7 still works at standard speed.

She has two fixes. She can keep Opus 4.7 and stop requesting fast mode, so the calls run at standard speed. Or she can point the script at Claude Opus 5, where fast mode runs in research preview on the Claude API at $10 per million input tokens and $50 per million output tokens.